**Retry logic for a Claude Academy export job**

A nightly job that downloads Claude Academy enrollments should issue its calls one after another, and it should be ready to pause. Budgeting only for the general Admin API rate limit falls short, since `GET /v1/organizations/academy/enrollments` adds a second limit that is particular to it. Sending too many requests yields status 429. The job doesn't have to guess how long to sleep before retrying, because the wait in seconds arrives in the `retry-after` header.